A table cell reading "not computed" or "no run for this day", with a reason drawn from the record's `gaps`, marks missing trend data in Anthropic's Claude for Manufacturing plugin. The matching chart line breaks at that day; no zero is substituted and no interpolation bridges it. This happens when the day has no record, when the metric is null, or when the record carries `data_complete: false`. It is how the morning-plant-pulse skill treats gaps in its Trend panel.